A global retailer manages Claude across many Slack workspaces in one Enterprise Grid. Its admin tool records, for each channel, whether Claude should speak up unprompted or wait to be mentioned. For a few channels the tool can never save that choice, yet Claude behaves the way the store managers picked in Slack.

The choice is the `reply_mode` setting of the Claude Tag API, which is in beta and open to Claude Enterprise organizations only. It controls how Claude takes part in a channel. Some channels are unable to store any reply mode, and a channel stored under a Grid's ID can be one of them.

Such a channel keeps the mode that people choose in Slack. The retailer's tool should stop sending a mode for these channels, and the managers should pick the one they want in Slack.